A workaround, in the context of non-promptable Claude Platform offerings, is another way to reach Claude that skips the limit the product enforces. Builders should look for these routes. Anthropic's example is a product whose web app has a limit while its API has none: in that case the offering might still be promptable.